Twenty-four hours separate the two timestamps in Anthropic's sample batch response: creation at `2024-09-24T18:37:24.100435Z` and expiry at `2024-09-25T18:37:24.100435Z`, identical down to the microsecond except for the day. The first value is the `created_at` field and the second is `expires_at`. Both belong to a Message Batch, the object that Claude's Message Batches API returns for a set of asynchronously processed Messages requests. That sample object carries the `id` `msgbatch_01HkcTjaV5uDC8jWR4ZsDV8d` and declares itself with `"type": "message_batch"`.